Three echoed messages track progress as stale local git branches are removed: "Processing branch" when the loop picks up a branch, "Removing worktree" when an associated worktree is removed, and "Deleting branch" just before the deletion. The deletion itself is `git branch -D "$branch"`, run after the worktree handling. These lines are part of the bash loop in the commit-commands plugin's `clean_gone` command (anthropics/claude-plugins-official), which targets branches marked [gone] because they were deleted on the remote.